Several teams share one Claude API backend for an HR onboarding assistant, and the lead engineer suspects that someone's middleware reorders tools or tidies old messages between turns. She wants evidence from real traffic before switching on any stricter behavior.

The `thinking-binding-controls-2026-08-01` beta header supplies it. On September 14, 2026, `input_transformations` gained a second entry type under that header, `thinking_mismatch_allowed`. Such an entry names a thinking block that failed the prefix check yet reached the model unchanged, because the API didn't enforce the check on that request.

The procedure has three steps. Send the beta header, log every `thinking_mismatch_allowed` entry, and trace the entries back to edits in `system`, `tools`, or earlier messages. Once those edits are found and dealt with, she can enforce the check with `prefix_mismatch_behavior`.